Keeping an automated bug-fixing agent from picking the repository, the base branch, or the `Fixes SHOP-1A` link is done by having the host open the pull request via a custom tool and then revoke the session's push access. Before that step, a signed Sentry webhook launches one Claude Managed Agents session for the issue. The agent gets the stack trace and Seer's root cause analysis from the Sentry MCP server with an `mcp_oauth` vault credential, writes a failing test in the mounted repository, and pushes a branch. That workflow is the `sentry-autofix/` quickstart.